Claude Design is Claude's tool for creating designs, interactive prototypes, one-pagers and other visual work through chat. It is one of the templates that an artifact can start from, and for that reason it isn't confined to one place: it works in any chat, in Claude Code and from the Artifacts tab. On-canvas editing comes with it, and so does the user's design system, meaning the brand's colors, typography and component patterns.